**Letting Claude use your own code**

Suppose a support application has a function that looks up an order, and Claude needs that information to answer a customer. Claude does not execute the function itself. It requests the call, the application runs the lookup, and the application hands the result back. On Claude Platform, this request, run and return pattern is called custom tools.